Whether a routine clinic letter, such as an appointment confirmation, waits in a queue depends on a choice the professor made. A professor who picked the formal queue style has even routine letters queue. One who picked lighter-touch lets them go out after student review, with no queue step. The chosen style likewise determines whether routine correspondence triggers a flag. These rules make up the supervision routing of the client-letter skill in the legal-clinic plugin, published in Anthropic's claude-for-legal repository.